10K Advisors, 28Stone Consulting and Accedia hold the Select tier in the Claude Service partners directory. According to their listings, 10K Advisors is a Claude and Salesforce consultancy founded in 2016. 28Stone Consulting, founded in 2011, builds custom software for capital markets and financial services, including electronic and hybrid trading platforms and legacy system modernization. Accedia is a European AI and custom software development company founded in 2012, with clients in 20 countries on 5 continents.